Aisha's documentation-search agent piles up page text with every tool call, and its requests keep growing. She wants the history condensed whenever the input passes 100,000 tokens, without writing the summarize-and-replace logic herself.

The beta tool runner in the Anthropic TypeScript SDK does that work when she calls `runner.compactBeforeNextTurn()`. Compaction, which replaces earlier messages with a summary, belongs to the `compact-2026-09-04` beta. The runner will not enable that beta on its own, so Aisha has to list it in `betas` when she calls `toolRunner()`.

```ts
const runner = anthropic.beta.messages.toolRunner({
  model: 'claude-sonnet-5-6',
  max_tokens: 1000,
  betas: ['compact-2026-09-04'],
  messages: [{ role: 'user', content: 'Find every page that mentions rate limits.' }],
  tools: [searchDocsTool],
});

for await (const message of runner) {
  if (message.usage.input_tokens > 100_000) {
    runner.compactBeforeNextTurn();
  }
}
```

The check on `message.usage.input_tokens` is the threshold that triggers the compaction.